Ramp is the customer example in Anthropic's October 6, 2025 article "Optimize code performance quickly." The article says that Ramp uses Claude Code, Anthropic's agentic terminal coding tool, to accelerate delivery across hundreds of services. Anthropic reported three results for the company: 1M+ lines of AI-suggested code in 30 days, an 80% reduction in incident triage time, and 50% weekly active usage across engineering teams.